If an existing Anthropic Workspace can't be switched to External Storage for its safeguards data (the `external` option), the remedy given in the Anthropic Terraform provider's documentation is a new Workspace created with that storage. A configuration that omits the setting changes nothing on an existing workspace, while a new one starts at `internal`, or at `none` for an organization with zero data retention. These rules belong to `inference_data_privacy.safeguards_storage` on `anthropic_beta_workspace`.